To choose well where to look for code and where to edit it, Claude Code benefits from orientation written down in advance. A short project summary and a tree output of key directories show where components live. Notes on main dependencies, unusual organizational choices and architectural patterns such as microservices, domain-driven design or particular frameworks complete the picture. Anthropic's guide of November 25, 2025 calls this a map and places it in the project's CLAUDE.md file.